`list_invoices` serves three purposes for Zoho Books in the business-pulse skill of Anthropic's Small Business plugin. With `date_start`/`date_end` for the month and `response_option=3`, it returns the count and summed `total`; this must be labelled invoiced revenue, not a profit and loss (P&L) figure, and the skill notes Zoho Books exposes no P&L report endpoint. With `status=unpaid` and `response_option=3`, the summed `balance` gives outstanding receivables. With `status=overdue`, sorted by `due_date`, each item carries `due_days`, `customer_name`, `balance` and `email`, and Claude buckets them by due date itself.